**Q: I'm about to build something for Zoom Team Chat and there are several kinds of sample apps. Does the Zoom plugin for Claude help me choose a starting point?**

Yes. The partner-built Zoom plugin, in Anthropic's knowledge-work-plugins GitHub repository, has a Team Chat skill with a reference file at `partner-built/zoom-plugin/skills/team-chat/references/sample-comparison.md`. It is a quick matrix meant to be used before building your own integration, so that you pick the right Team Chat or chatbot sample shape first. Four shapes appear in it: the minimal webhook bot, the full chatbot sample, the LLM-enhanced bot and the multi-language sample. For each shape, the matrix gives the situation it suits best, its strengths and its watch-outs.